# Five beliefs about kept thinking that don't hold up

Claude models with preserved thinking run a prefix check on thinking blocks sent back to them, comparing each with the conversation it came from. The related controls and compaction are beta features of the Claude API.

**"An accurate summary from my own code is as good as the API's."** Accuracy is not the test. Your summary displaces the messages the later thinking followed, so thinking in turns kept after it fails. This is so with or without on-demand compaction.

**"A successful compaction call proves the kept thinking is fine."** The compaction response is silent on the matter. Only the first request made with the block swapped in tells you.

**"Any model will do for testing."** A model that cannot read a thinking block drops it and raises nothing. Run every test step on a model that performs the check. Claude Fable 5.1 (`claude-fable-5-1`) is the first that does.

**"A mismatch always takes production requests down."** Setting `thinking.block_binding.prefix_mismatch_behavior` to `"drop_block"` (header `thinking-binding-controls-2026-08-01`) lets them succeed. Every removed block is listed in `input_transformations` with `reason: "prefix_binding_mismatch"`. When an entry's `path` points into a kept turn, a condition for that turn's thinking was not met.

**"`block_binding` works with every thinking configuration."** On Claude Sonnet 5.5 and Claude Haiku 5.5 it works only alongside `thinking: {"type": "adaptive"}`. With a different thinking setting on those two models, either meet every condition (compaction on a preserved-thinking model, kept turns unchanged and directly after the summarized messages, stable `system` and `tools`) or delete the `thinking` and `redacted_thinking` blocks from the kept turns.